**Design note: getting a pinned commit into each per-session sandbox**

*Context.* Our agent runs on Claude Managed Agents, which is in beta (header `managed-agents-2026-04-01`), in a self-hosted environment. A spawn script, called by `ant beta:worker poll --on-work`, starts a fresh sandbox for every session. Each session has to work on one particular commit of our GitHub repository.

*Constraint.* Anthropic will not put the repository there for us. Self-hosted sandboxes get no file mounts and no GitHub repository mounts from Anthropic, so anything specific to a session arrives only if our code places it.

*Decision.* The service that creates a session records the commit SHA in the session's `metadata` field. Our Go service sees that field as `Metadata`, which is also its name in the C# SDK. The field holds a pointer to the content, and a commit SHA or an S3 path both serve that purpose.

*Rejected option.* We first planned to read the SHA from the work item, which is the unit of work claimed from the environment's queue and handed to the script as JSON on standard input. That plan fails because the work item identifies the session by ID and leaves its metadata out. The script therefore makes one extra call, `GET /v1/sessions/{session_id}`, and takes the SHA from `metadata` in the retrieved session.

*Ordering.* The checkout has a deadline: the files must be in the working directory before the first tool executes. The script therefore runs in this order:

1. Take the session ID from the claimed work item.
2. Retrieve the session and read the SHA.
3. Check out that commit into the working directory.
4. Let the worker begin running tools.